# Lab: From an MCP-Backed Agent to a File on Your Disk

In this lab, a Claude Managed Agents agent uses an MCP tool server, and you fetch a file that it produced. You need an environment (`env_abc123`) and a vault (`vlt_abc123`), which is a credential store holding the credentials for the server's URL.

```bash
HEADERS=(
  -H "Content-Type: application/json"
  -H "x-api-key: $ANTHROPIC_API_KEY"
  -H "anthropic-version: 2026-10-21"
  -H "anthropic-beta: managed-agents-2026-04-01"
)
```

**Create the agent first.** The server goes in the top-level `mcp_servers` array with no authentication.

```bash
curl -X POST https://api.anthropic.com/v1/agents "${HEADERS[@]}" -d '{
  "name": "MCP Agent",
  "model": "claude-opus-5-6",
  "mcp_servers": [
    { "type": "url", "name": "my-tools", "url": "https://my-mcp-server.example.com/sse" }
  ],
  "tools": [
    {
      "type": "agent_toolset_20260401",
      "default_config": { "permission_policy": { "type": "auto" } },
      "configs": [
        { "name": "web_fetch", "enabled": false },
        { "name": "web_search", "enabled": false }
      ]
    },
    { "type": "mcp_toolset", "mcp_server_name": "my-tools" }
  ]
}'
```

Both web tools are off because this job does not need the web. Under the `auto` policy a call can pause for approval. Answer `deny` when nobody is watching, and never allow every paused call.

**Create the session second.** Credentials enter here, through `vault_ids`.

```bash
curl -X POST https://api.anthropic.com/v1/sessions "${HEADERS[@]}" -d '{
  "agent": "agent_abc123",
  "environment_id": "env_abc123",
  "async_tools": { "type": "enabled" },
  "vault_ids": ["vlt_abc123"]
}'
```

**Fetch the result.** After you have sent a task and the agent has written to `/mnt/session/outputs/`, list those files by giving the session ID as `scope_id`. Then download one by its file ID.

```bash
curl "https://api.anthropic.com/v1/files?scope_id=$SESSION_ID" \
  -H "x-api-key: $ANTHROPIC_API_KEY" \
  -H "anthropic-version: 2026-10-21" \
  -H "anthropic-beta: managed-agents-2026-04-01"

curl "https://api.anthropic.com/v1/files/$FILE_ID/content" \
  -H "x-api-key: $ANTHROPIC_API_KEY" \
  -H "anthropic-version: 2026-10-21" \
  -o downloaded_file.txt
```

The listing includes the beta header, and the download leaves it out.